**Worked example: changing a streaming accumulator in the Anthropic Python SDK**

A streaming accumulator applies events to a snapshot of the result. This example follows a contributor to anthropics/anthropic-sdk-python who is handling a `message_delta` field under the rules in the repository's CLAUDE.md.

Most of the SDK is generated from the OpenAPI spec, so a codegen run can add something that hand-written code overlooks. Suppose that happens and `test_message_delta_fields_are_all_accumulated` fails. That test is a tripwire: it breaks when codegen adds something the accumulator misses. The `TRACKS_TOOL_INPUT` exhaustiveness test serves the same purpose. Both the beta and stable versions must keep passing, and any new hand-written list needs a tripwire of its own.

The contributor's first draft updates the snapshot only when the field is truthy. An event carrying `[]` exposes the bug, because the empty list is falsy and the old value survives. According to the guide, a `message_delta` field replaces the snapshot's value whenever it is present, so the condition becomes `is not None`. Merging is equally wrong for a `signature_delta`, which also replaces.

Next comes an event type the code has never seen. Since this is data, the accumulator returns it unchanged and handles only the types it knows, following `lib/sessions/_accumulate.py`. A permission or security decision would go the other way and treat the unrecognized value as a denial.

The draft also makes a defensive copy. CLAUDE.md asks whether it is needed: a copy stays only if the author can name the mutation it prevents, and a test must pin that. Two neighboring design rules apply during review as well. A parameter isn't exposed on a path where it does nothing, and a subclass isn't passed into `super().__init__()`.